Branch A of the `tres-invoice-bill-matching` skill (TRES Finance plugin for Claude Code) applies when the user has a transaction hash. Its first action is a TRES GraphQL `transaction` query that returns the transaction and its `children`, the sub-transactions, with their amounts, direction, fiat value, parties and asset:

```graphql
query GetTx($hash: String!) {
  transaction(identifier: $hash, currency: "usd", limit: 1) {
    results {
      id identifier timestamp platform
      children {
        id amount balanceFactor isInternalTransfer
        fiatValue
        sender    { identifier displayName isInternal }
        recipient { identifier displayName isInternal }
        asset { symbol identifier }
      }
    }
  }
}
```